Sending Messages API requests for Claude in Amazon Bedrock directly to one region, with no inference profile involved, is supported in seven AWS regions. Three are in the US: `us-east-1`, `us-east-2`, and `us-west-2`. Two are European, namely `eu-north-1` in Stockholm and `eu-west-1` in Ireland. The remaining two are in Asia Pacific: `ap-northeast-1` in Tokyo and `ap-southeast-4` in Melbourne. These regions have the endpoint type called In-region only.